**When only one Claude product shows many errors for a connector**

Suppose a directory connector's calls from Claude Desktop show a high error rate while its calls from claude.ai and Claude Code look normal. The cause may be a client-side problem on Anthropic's side rather than a fault in the author's remote MCP server. Authors see this kind of split in the Usage by product table at claude.ai/directory/manage, a beta metric for published servers that breaks 7-day error rates down by the Claude product the calls came from.